**How to write action handlers for the computer use toolset in Python**

With `computer_toolset_20260801` on the Claude API, Claude requests a desktop action by emitting a `tool_use` block. The block's `name` is a member of the toolset, such as `screenshot`, `left_click` or `type`, and its `input` holds the arguments. A handler branches on the name and reads what it needs from the input. In this example, stub functions stand in for real screen capture, mouse and keyboard control.

```python
PLACEHOLDER_PNG = "iVBORw0KGgoAAAANSUhEUgAAAAEAAAABCAYAAAAfFcSJAAAADUlEQVR42mNkYPhfDwAChwGA60e6kgAAAABJRU5ErkJggg=="


def capture_screenshot():
    return [
        {
            "type": "image",
            "source": {
                "type": "base64",
                "media_type": "image/png",
                "data": PLACEHOLDER_PNG,
            },
        }
    ]


def click(coordinate=None):
    if coordinate is None:
        return "clicked at current cursor"
    x, y = coordinate
    return f"clicked at ({x}, {y})"


def type_text(text):
    return f"typed: {text}"


def handle_computer_action(name, tool_input):
    match name:
        case "screenshot":
            return capture_screenshot()
        case "left_click":
            return click(tool_input.get("coordinate"))
        case "type":
            return type_text(tool_input["text"])
    raise ValueError(f"Unknown or unimplemented member: {name}")
```

Return an image for `screenshot`. Its answer is a list holding an image block with base64 PNG data, not a line of text. A real executor puts the captured screen where the placeholder is. The other two handlers return strings, and both forms work, because the `content` of a `tool_result` may be a string or a list of content blocks.

Read the click position with `.get`. Claude may omit `coordinate` on `left_click`, which means the click lands wherever the cursor already is.

Finish with an exception, so that a member the code does not know or has not implemented fails visibly.

When you wrap a handler's return value, the `tool_result` block needs `tool_use_id` set to the call's `id` and `"toolset_name": "computer"` alongside the content.